**Q: I heard Claude's prompt cache only lasts five minutes. So if my first request writes it at 9:00, it's gone at 9:05 no matter what?**

The clock isn't tied to the original write. With default settings, the Claude API prompt cache expires five minutes after the start of the most recent request that used it, and every read restarts the five minutes. If a request writes the cache at 9:00 and others with the same cached system prompt start at 9:04, 9:08 and 9:12, all three read from the cache. Once more than five minutes pass without a request using it, the next request with that prefix (the cached opening text) writes it to the cache again.